**Q: Some wallets in my import file were added to Tres Finance earlier. My understanding is that I can leave them in and the upload will still go ahead. Is that right?**

That's right. Under the tres-wallets-upload skill in the TRES Finance plugin for Claude Code, a wallet that already exists in Tres is marked as a yellow ⚠️ warning, not as an error. The skill tells Claude to proceed with it, because the API will update the existing wallet. Errors are handled differently: an invalid address format or a duplicate within the batch has to be fixed or removed by you.